Reviewing members' local Claude Code and Cowork sessions for up to 30 days is possible in a Claude Enterprise organization under the HIPAA configuration, and it falls under the Business Associate Agreement (BAA). The route is the Compliance API, which must be turned on for the organization before sessions appear there. One gap applies: as long as the organization has zero data retention (ZDR) for Claude Code, its Claude Code sessions go uncaptured.